Accepting the Enterprise Frontier Safeguards (EFS, in beta) terms happens in Anthropic's Verification Portal at https://portal.anthropic.com, after opening **Enterprise Frontier Safeguards** under **Programs**. A company can't undo that acceptance itself. Linking another of its organizations is equally beyond its own reversal, and so is selecting **Customer use**. The procedure for turning on EFS begins with reading what getting access changes, ahead of any click in the portal.